Priya has just joined a team that maintains a Zoom integration. She has the partner-built Zoom plugin for Claude, from Anthropic's knowledge-work-plugins repository, and wants to know where its sign-in material lives before she starts reading.

The plugin's `zoom-oauth` skill, its reference for Zoom authentication, sorts the supporting documents under `oauth/` into four folders by purpose. `concepts/` explains core OAuth concepts. `examples/` holds complete working code. `troubleshooting/` collects problem-solving guides. `references/` has three lookup files: `oauth-errors.md`, the complete error code reference, plus `classic-scopes.md` and `granular-scopes.md`, which cover Zoom's two styles of permission scope.

Priya picks a folder by the kind of question she has. For how something works she opens `concepts/`, for code to adapt `examples/`, for a failing login `troubleshooting/`, and for one particular code or scope `references/`.